**The reminder for a deadline that never comes**

A developer at a veterinary clinic chain wrote a nightly script that syncs staff accounts with the company's Claude Enterprise organization, which is managed in claude.ai. She wonders how long the script's credential will last and starts drafting a calendar reminder for the day it stops working.

The script uses an Enterprise Admin API key, the credential a program holds to manage a Claude Enterprise organization within the scopes chosen for it. This kind of key doesn't expire, so there is no end date to track. If she wants a fresh key anyway, the swap is hers to start: create a new key, move the script to it, confirm that its calls succeed, and delete the old one on the API settings page in claude.ai at https://claude.ai/admin-settings/api-access.